# How to guarantee native cleanup in a C++/CLI wrapper

These steps follow Pattern 4 of the Zoom plugin's UI Integration Guide for Zoom Video SDK Windows (repository anthropics/knowledge-work-plugins). The sample class, `ManagedWrapper`, is a managed `ref class` that owns a native object, `m_pNative`, and a native event handler, `m_pHandler`.

**1. Write both special members.** The destructor, `~ManagedWrapper()`, is called by C#'s `Dispose()` or by a `using` statement. The finalizer, `!ManagedWrapper()`, is called by the garbage collector if Dispose wasn't called. The guide pairs them so that cleanup is guaranteed.

**2. Put the release code in the finalizer, in reverse order of creation.** Delete the handler first, then shut down and delete the native object. Test each pointer before deleting it and set it to `nullptr` afterward.

```cpp
!ManagedWrapper() {
    if (m_pHandler) {
        delete m_pHandler;
        m_pHandler = nullptr;
    }
    if (m_pNative) {
        m_pNative->shutdown();
        delete m_pNative;
        m_pNative = nullptr;
    }
}
```

**3. Have the destructor reuse that code.** It checks the `m_disposed` flag, runs the finalizer logic, sets the flag, and calls `GC::SuppressFinalize(this)` because the finalizer is no longer needed.

```cpp
~ManagedWrapper() {
    if (!m_disposed) {
        this->!ManagedWrapper();
        m_disposed = true;
        GC::SuppressFinalize(this);
    }
}
```

**4. Dispose from C#.** One option is an explicit `Dispose()` call in a `finally` block, which runs `~ManagedWrapper()`. The other, which the guide prefers, is a `using` statement that calls `Dispose()` automatically at the closing brace.

```csharp
using (var wrapper = new ManagedWrapper()) {
    wrapper.Initialize();
}
```